A fitness-coaching app on the Claude API has an old test suite that its lead developer sums up in one line: the workout questions are realistic, but the scoring is mostly gut feeling. She cannot decide between keeping the suite and scrapping it.

When Claude builds an eval through `/claude-api build-eval`, reuse depends on trust, judged by both an audit of the suite and the app's owner. There are three outcomes:

- **Both trust it:** the suite becomes the starting point, and its grading is reused.
- **Only the inputs are trusted:** the inputs stay, and the grading is rebuilt.
- **It is not trusted:** the suite is treated as one source of inputs among several.

The coaching suite falls in the middle case. The workout questions carry over into the new eval, and the effort goes into a new way of grading the app's replies.